`long_edge_scale` and `total_pixels_scale` are the two ratios that this Python helper computes to fit a Claude API computer use screenshot into the limits of models earlier than Claude Opus 4.7: 1,568 pixels on the long edge and roughly 1.15 megapixels in total.

```python
import math


def get_scale_factor(width, height):
    long_edge = max(width, height)
    total_pixels = width * height

    long_edge_scale = 1568 / long_edge
    total_pixels_scale = math.sqrt(1_150_000 / total_pixels)

    return min(1.0, long_edge_scale, total_pixels_scale)
```

For a 2560x1440 screen the ratios are about 0.61 and 0.56, so the pixel total decides. Claude Opus 4.7 and later models have higher limits, and these constants are not meant for them.